**Are the Admin API tunnel endpoints still the right ones?**

*Our scripts manage tunnels through `/v1/organizations/tunnels` in the Admin API. A colleague says that's the old way and it's already gone. Who's right?*

Your colleague is half right. The Tunnels API, whose paths begin with `/v1/tunnels`, supersedes the Admin API endpoints at `/v1/organizations/tunnels`. Those older endpoints haven't disappeared yet, though: they remain available during a migration window.

When you move over, keep the conditions of the replacement in mind. The Tunnels API is in research preview, requires the `anthropic-beta: mcp-tunnels-2026-06-22` header, and may change without a deprecation period. To list a tunnel's certificates under the newer API, for example, you call `GET /v1/tunnels/{tunnel_id}/certificates`.